A custom retry written as middleware for the Anthropic PHP SDK sends the request more than once, and it needs no signing logic of its own. Token refresh and the signing or authorization of cloud-platform requests happen at the inner end of the middleware chain, so every follow-up request is signed anew, after your edits. All of this goes through one argument, the `$next` closure, which runs the rest of the chain and sends the request. Invoke it repeatedly for follow-ups, a single time to forward, or not at all to return a response you already have, such as a cached one.